**Ordinary tool call vs. async tool call: what's the real difference?**

*Short version, please. Claude Messages API.*

The difference is how many results the call receives. An ordinary call has exactly one result, and the conversation is halted until that result shows up. An async call receives more than one. Because an early result can say that the work is still in progress, the conversation moves forward while the tool is running, and the outcome follows in a later message.

Take a long test run. Handled the ordinary way, everything pauses until the tests end. Handled as an async call, your application first reports that the run has started, Claude keeps going, and the test output arrives afterward as another result for that call.